**`fetch_okta_token`: a Python token provider for Okta**

`fetch_okta_token` is an example token provider for Workload Identity Federation to the Claude API with the Anthropic Python SDK. It takes no arguments, posts a `client_credentials` request to Okta, raises on an HTTP error and returns the access token as a `str`. The helper `build_signed_client_assertion()` is the workload's own code.

```python
import os
import httpx2

def fetch_okta_token() -> str:
    response = httpx2.post(
        f"{os.environ['OKTA_ISSUER']}/v1/token",
        data={
            "grant_type": "client_credentials",
            "scope": "anthropic.access",
            "client_assertion_type": "urn:ietf:params:oauth:client-assertion-type:jwt-bearer",
            "client_assertion": build_signed_client_assertion(),
        },
    )
    response.raise_for_status()
    return response.json()["access_token"]
```